**"What's in this image?" as a working Python script**

To learn what a saved PNG shows, a developer can encode it and put that question to `claude-opus-5-6` through the Claude API Python SDK. The user message leads with the encoded picture and places the question after it, and `max_tokens` is 16000. This whole arrangement is a base64 vision request.

```python
import anthropic
import base64

client = anthropic.Anthropic()

with open("image.png", "rb") as f:
    image_data = base64.standard_b64encode(f.read()).decode("utf-8")

response = client.messages.create(
    model="claude-opus-5-6",
    max_tokens=16000,
    messages=[{"role": "user", "content": [
        {"type": "image",
         "source": {"type": "base64", "media_type": "image/png", "data": image_data}},
        {"type": "text", "text": "What's in this image?"}
    ]}]
)
```